**Sharing one recovery path across several clouds**

A service that calls Claude Opus 5.6 on more than one platform may want a single routine for the 400 raised when edited history invalidates a thinking block. Resending with `thinking.block_binding.prefix_mismatch_behavior: "drop_block"` can be that routine on Vertex, Bedrock, Claude Platform on AWS and the Claude API. It shouldn't be assumed for Foundry, where availability hasn't been confirmed. The dividing line is a beta that the setting depends on, `thinking-binding-controls-2026-08-01`.